**Vaults: Anthropic-managed credential storage for agent sessions**

Vaults are the resource in Claude Managed Agents (beta) that holds secrets for an agent's sessions. The developer puts credentials into a vault, and Anthropic manages them on the developer's behalf. A session is then given the vault through `vault_ids`. The stored credentials can be MCP credentials (OAuth with auto-refresh, or static bearer tokens) or `environment_variable` credentials. Vaults are created under `/v1/vaults`, and requests to that path use the beta header `anthropic-beta: managed-agents-2026-04-01`.